When an application sends Claude API requests through a custom `base_url`, a gateway or proxy may be handling them, and that intermediary may refuse a tool field that the API itself accepts. The field to be careful with is `eager_input_streaming`, which disables buffering of a tool's streamed input. Before adding it to such code, get confirmation that the upstream is the real API. Without that confirmation, omit it.